The type of a Claude Developer API key follows from the identity it acts as. A key acting as you is a personal key, made by selecting your own name with the **(you)** marker. One acting as a service account is a service account key, an option limited to organization admins. A key tied to neither, chosen through **Not linked**, is a legacy workspace key and isn't meant for new integrations. All three come from the **Linked account** setting in the Claude Console.